**Adding a line break while editing a prompt with Vim keys**

Someone writing a multiline prompt in Claude Code's Vim mode needs a way to start a new line without sending the message. Habit from standard Vim points to Enter in INSERT mode, but in Claude Code that keypress still submits the prompt. The keys that do insert a newline are Ctrl+J, or, from NORMAL mode, `o` and `O`.